The rivet-sdk skill of the partner-built Zoom plugin (anthropics/knowledge-work-plugins) attaches two risks to its Rivet Team Chat standup bot scenario. The first concerns scopes: when they are misaligned, endpoint failures follow. The second concerns the Marketplace event subscription: a wrong port configured there prevents callbacks. The bot in question starts from a slash command entering its chatbot webhook and then queries Team Chat endpoints.